**Custom content documents put chunking in the developer's hands**

A custom content document is the citation input for the Claude API in which the developer, not the API, draws the chunk boundaries. A chunk is the smallest unit that Claude can cite. Plain text and PDF documents are divided into sentences automatically, but a custom content document gets no further splitting: each text block supplied is treated as one chunk. A block holding one table row is cited as that row, and a block holding three sentences is cited as all three together.